Marisol runs a small bookkeeping practice and signs in to Claude with the same email address she has used for years. After a colleague's inbox was broken into, she wondered what would stop a stranger who got into her email from walking straight into her Claude account.

Two-step verification by text message is the Claude feature built for this risk. It adds a second check: after Marisol signs in with her email, Google, or Apple, Claude texts a six-digit code to her phone, and she types that code in to confirm that she is the one signing in. The feature is offered on the Free, Pro, Max, Ultra, and Team plans, and she turns it on at claude.ai in a web browser under Settings > Account. She should choose a number she expects to keep, since she can't sign in without texts at it.